Adaptive thinking is the mode in which a Claude model decides for itself how much to think, steered by the effort parameter. On Claude Sonnet 5.6 it is always on, and effort sets its depth. The Claude API default for effort on Claude Sonnet 5.6 is `medium`. Adaptive thinking differs from extended thinking, which is the manual `budget_tokens` mode found on earlier models.